When a team plans to connect its MCP servers to Claude Enterprise through a tunnel, it needs two people lined up. Steps in claude.ai, such as creating the tunnel and its tokens, belong to an Owner or Primary Owner. Deployment of the tunnel stack falls to an engineer, whose shell should be bash or zsh. The target environment decides the tool: on a Linux host the MCP tunnel is installed with Docker Compose, and on Kubernetes it is installed with Helm.